**I'm new to Managed Agents and setting up a research subagent. I was going to put something like "helper agent" in `description`. What would be better?**

Write two things in it: what the agent is, and how to brief it. In a multiagent session of Claude Managed Agents (beta), a coordinator agent delegates tasks to workers. A research worker can be described like this in the Python SDK's `client.beta.agents.create(...)`:

```python
name="Web researcher",
description="Fast, low-cost, read-only researcher. Give it one well-scoped question; it searches, reads, and reports findings with sources.",
```

The first sentence characterizes the worker as fast, cheap and unable to change anything. The second gives the shape of a good brief, which is one well-scoped question, and says what comes back: findings with their sources.